**Q: Why do reviewers on the Anthropic Rust SDK want each item's docs to repeat context that's explained elsewhere?**

An editor's hover shows one item's docs and nothing else, so the CLAUDE.md of anthropics/anthropic-sdk-rust requires each public item's docs to stand alone. It spells out how:

- Name or link a product term on first use: "message batch", not "the batch".
- Repeat a noun where a pronoun could mean two things.
- Give each case its own sentence.
- List three or more conditions as bullets.
- Say what follows from a rule, which means what fails and what to do instead.